**When did Claude Code get dynamic workflows, and is the feature still limited to some kind of preview?**

Anthropic introduced dynamic workflows in Claude Code on May 28, 2026, presenting them as a way to help Claude take on the most challenging tasks end-to-end. An update added to that announcement states that dynamic workflows are now generally available. In a dynamic workflow, Claude writes orchestration scripts that spread a large task across many subagents running in parallel, and the work is checked before it reaches you.